**Q: We might swap `claude-opus-5-6` for `claude-haiku-5-5` in our document reader. Will the PDF part break, or need activating again?**

PDF input remains supported, and there is nothing to activate. Every Claude model can read PDFs, so `claude-haiku-5-5` accepts the same `document` content block as `claude-opus-5-6`. PDF support is marked "always on" for the Messages API and for Managed Agents alike, which means a developer never has to enable it.

What can vary is the request limit and the platform. A request may hold up to 600 pages, or 100 pages when the request's context window is under 1M tokens, so check that figure for your setup. Some platforms also restrict how the file is supplied: Amazon Bedrock, for instance, takes base64 sources only. The PDF itself must be a standard one without passwords or encryption.